For a genealogy research tool in Python, Claude uses both web search and a custom family-tree lookup. The developer is writing the loop by hand and needs the exact rule for when to continue.

A manual agentic loop on the Claude API keeps going while `stop_reason` is `tool_use` or `pause_turn`, plus `compaction` if you set `pause_after_compaction`. Your code runs tools only at `tool_use`. A `pause_turn` means the server-side tool loop reached its iteration limit: append the response and send again, with the resumes capped.

```python
for _ in range(20):  # your own cap
    response = client.messages.create(
        model="claude-opus-5-6", max_tokens=16000, messages=messages, tools=tools
    )
    if response.stop_reason not in ("tool_use", "pause_turn"):
        break
    messages.append({"role": "assistant", "content": response.content})
    if response.stop_reason == "tool_use":
        messages.append({"role": "user", "content": run_tools(response)})
```

Here `run_tools` is your function, returning the `tool_result` blocks. When resuming a paused turn after a response has a container, also pass `container` with the last `container.id`.